Creating a new Zoom Docs file by import and reading a file's content as Markdown each need their own OAuth scope on the token used with the Zoom Docs MCP server. Reading depends on `docs:read:export`, and creating depends on `docs:write:import`. Scopes for Whiteboard form a different set and are described in `whiteboard/SKILL.md`. The pair for Docs is the minimum named by the zoom-mcp runbook in the partner-built Zoom plugin, found in Anthropic's knowledge-work-plugins repository.